The test-driven development workflow in Claude Code has four steps:

1. Feed context into Claude by showing it the relevant files.
2. Ask Claude to brainstorm test cases that would validate the new feature.
3. Select the most relevant tests and have Claude write them.
4. Ask Claude to write code that passes the tests.

In the last step, Claude iterates on the implementation until all tests pass.